**Why aren't object reads and writes in CloudTrail Event history?**

*I assumed CloudTrail Event history logged everything. I can see Anthropic assuming roles for our Enterprise Frontier Safeguards bucket on S3, but there's no sign of objects being written or deleted. Is Anthropic not using the bucket?*

The absence doesn't tell you that. Reads, writes, and deletes of objects are Amazon S3 data events, and CloudTrail **Event history** leaves them out. For customer-owned storage with Enterprise Frontier Safeguards (in beta), it shows Anthropic assuming your IAM roles, but not the object operations in your bucket. If you want CloudTrail to capture those operations, enable data event logging for the bucket. Expect a cost, since AWS bills for data event logging.